**Q: Why does the Dockerfile in anthropics/riv2025-long-horizon-coding-agent-demo bother creating a separate user? Running the container as root seems simpler.**

Root doesn't work with `bypassPermissions`. The archived demo's CLAUDE.md notes that `bypassPermissions` requires a non-root user, because the Claude CLI refuses the `--dangerously-skip-permissions` flag when it is running as root.

To meet that requirement, the Dockerfile creates a non-root user named `agent` with UID 1000. If you adapt this AWS re:Invent 2025 demo and change the container to run as root, the Claude CLI will refuse that flag, so keep a non-root user in the image.